Sample `ant auth status` output from the Claude Platform `ant` CLI, for an OAuth sign-in under the `default` profile, looks like this:

```text
Active profile:  default
Config dir:      ~/.config/anthropic
Profile config:  ~/.config/anthropic/configs/default.json
Credentials:     ~/.config/anthropic/credentials/default.json

Credentials
  (active) * Profile (user_oauth) [via active_config]       sk-ant-oat01-EXA...
...

Workspace
  (active) * Workspace                                      wrkspc_01... (Engineering)
```

The top block gives the active profile and the file locations. The credentials row shows a `user_oauth` profile whose token starts with `sk-ant-oat01-`. The workspace row pairs the `wrkspc_01...` ID with the workspace name, here `Engineering`.